**Q: I lead a team running several apps on Claude, and each group words its prompts differently. What do shareable prompts in the Anthropic Console give us?**

They give you a centralized way to develop, refine, and standardize prompts across your organization. With shareable prompts in the Anthropic Console, team members can access a shared library of prompts and collaborate on it. Anthropic says this makes it easier to establish best practices and to ensure consistent quality across all of an organization's Claude-powered applications. The feature arrived with the upgraded Console, which Anthropic made available to all users.